# Worked example: from a Windows meeting bot to one MP4

A developer is building a headless bot with the Zoom Meeting SDK for Windows and wants a single playable file at the end. She follows the `zoom-meeting-sdk-windows` skill from the partner-built Zoom plugin in anthropics/knowledge-work-plugins.

**Finding sample code.** The skill points to two Zoom repositories on GitHub. One, meetingsdk-windows-raw-recording-sample, holds official raw data capture samples. The other, listed as meetingsdk-windows-local-recording-sample and located at zoom/meetingsdk-windows-local-recording-container-sample, covers local recording with Docker. She wants raw data, so she reads the first.

**Joining.** Her bot will enter meetings outside its own account. The skill recommends the App Privilege Token (OBF) for bots, so she sets it as `app_privilege_token` in JoinParam, the parameters for joining the meeting.

**Merging the captures.** After the meeting she has `output.yuv`, with 1280x720 frames, and `audio.pcm`, in mono. The skill's command gives ffmpeg both inputs, each preceded by its own format flags, and then the output options:

```cmd
ffmpeg -video_size 1280x720 -pixel_format yuv420p -f rawvideo -i output.yuv ^
       -f s16le -ar 32000 -ac 1 -i audio.pcm ^
       -c:v libx264 -c:a aac -shortest output.mp4
```

**Reading the audio line.** On the second line, `-f s16le` declares signed 16-bit little-endian PCM. The sample rate is set by `-ar 32000`, which matches the 32kHz that the skill says Zoom uses. Mono is indicated by `-ac 1`, and a stereo file would take `-ac 2` in its place. The result of the command is `output.mp4`, which carries both video and audio.